**Q: Where do I find out how data in our university's Claude for Education account is kept and handled?**

Go to Anthropic's Privacy Center at privacy.claude.com and open the commercial customers collection, located at https://privacy.claude.com/en/collections/10663361-commercial-customers. It has comprehensive information about data retention and handling for a Claude for Education account. The Privacy Center includes three kinds of material: FAQs on Anthropic's policies, terms of service details, and information on privacy controls. For the administrative feature that lets you customize retention, the Claude Help Center has a separate article titled "Configure custom data retention controls."